**The `if ! found=$(...)` pattern in a Claude Code hook**

This bash pattern runs a policy check script, stores its output in `found`, and enters the `if` body when the script fails. The body sends the broken rule and the captured output to stderr, then exits 2 so that Claude sees both. The version below comes from Claude Academy's example hook, where `$file` is the edited path.

```bash
if ! found=$("$CLAUDE_PROJECT_DIR"/scripts/check-endpoints.sh "${file#"$PWD"/}"); then
  echo "secure-api-review rule 4: a pii field reaches a log or an error message." >&2
  echo "$found" >&2
  exit 2
fi
```